# Design note: background compaction on Google Cloud and Microsoft Foundry

**Context.** An assistant holds long Claude conversations and will use background compaction, in which the Messages API writes a summary while the conversation proceeds and the application swaps it in afterward. The feature is in beta and requires `compact-2026-09-04`. The candidate deployments are Claude Models on Google Cloud (Google managed), Microsoft Foundry (hosted on Anthropic), and Microsoft Foundry (hosted on Azure). All three offer the beta, as do the Claude API, Amazon Bedrock, Amazon Bedrock (bedrock-runtime), and Claude Platform on AWS, but model coverage varies from one platform to the next.

**Matching lists.** Google Cloud (Google managed) and Foundry (hosted on Anthropic) support an identical set of 17 models:

- Claude Fable 5.2, Fable 5.1, and Fable 5
- Claude Mythos 5.2, Mythos 5.1, and Mythos 5
- Claude Opus 5.6, Opus 5.5, Opus 5, Opus 4.8, Opus 4.7, and Opus 4.6
- Claude Sonnet 5.6, Sonnet 5.5, Sonnet 5, and Sonnet 4.6
- Claude Haiku 5.5

**The narrower option.** Foundry (hosted on Azure) covers fewer models. It lists three Opus versions (5.5, 5, and 4.8), three Sonnet versions (5.6, 5.5, and 5), and Haiku 5.5. Fable and Mythos models are absent, along with Opus 5.6, Opus 4.7, Opus 4.6, and Sonnet 4.6.

**Decision.** All seven Azure-hosted models also appear on the longer list, so any of them supports the feature on all three deployments. The design selects Claude Sonnet 5.6. Choosing Claude Opus 5.6 or Claude Fable 5.2 would limit background compaction to Google Cloud and Anthropic-hosted Foundry among these candidates.